**Attach call succeeded and status says `active`. Good to send production traffic?**

Hold off for now. In Enterprise Frontier Safeguards (beta), attaching a customer-owned Cloud Storage bucket to a workspace doesn't take effect immediately, even though the Admin API request succeeded. Before sending traffic that has to be stored in your bucket, confirm that new objects are arriving there.

Use test requests with no sensitive data for the check. Once objects show up, wait another 10 minutes, since Anthropic's servers don't all pick up the change at once. If another workspace already sends data to the same bucket, new objects don't prove that this attach took effect, so ask your Anthropic account team before sending real traffic.